**Decision Guide: Matching a Sales Need to the Apollo.io Connector for Claude**

Apollo is described in its Claude marketplace listing as a B2B (business-to-business) sales intelligence and sales engagement platform connected to Claude. The listing sums up the Apollo.io connector in one line: "Find leads by hiring and funding signals, enrich contacts, and manage outreach sequences". The situations below show which capability answers which need.

**You want to know which companies are hiring, funded, or growing.** Ask for signals. The connector surfaces hiring, funding, and headcount-growth signals, and it takes them from company data and job postings.

**You have a website domain and little else.** Use company enrichment, which fills in details about a business. Working from the domain, the connector finds industry, headcount, revenue, and funding details.

**You have many domains.** Company enrichment still applies, since it runs in batches as well as on one company at a time.

**You have found promising leads and want to keep them.** Save them. The terms differ by record type: a saved person becomes a contact, and a saved company becomes an account. Lists are the means of organizing them.

**You need to record or find an opportunity.** Turn to the pipeline features, which let you create deals and search for them.

**You have finished a call or have follow-up work.** The connector logs phone calls and manages tasks, both of which the listing groups with deals as ways to keep the pipeline moving.